The cluster prerequisites for self-hosted Claude Managed Agents on Kubernetes start with the version: 1.30 or later. The cluster also needs three capabilities, each with a Google Kubernetes Engine (GKE) equivalent:

* The Agent Sandbox controller, which on GKE is the Agent Sandbox add-on.
* Nodes that run gVisor, which on GKE means a GKE Sandbox node pool.
* A network plugin that enforces NetworkPolicy, which on GKE is Dataplane V2 or Calico.

Other kinds of cluster follow the same install steps, though their prerequisites and a few chart values differ.